# Why long-running agents need memory and context editing

A context window is the amount of text that a model can take in at one time. The Claude Cookbook notebook "Memory & context management with Claude Sonnet 4.6", published May 22, 2025, gave its size for the Claude 4 family as 200k tokens. A window that large still leaves four challenges:

- **Context limits.** A long conversation or a complex task can exceed the available context.
- **Computational cost.** Attention scales quadratically, so large contexts are expensive to process.
- **Repeated patterns.** Similar tasks in separate conversations need the same context explained every time.
- **Information loss.** Important information from earlier on gets lost when the context fills up.

For an AI agent that works across many sessions or on a long task, these come down to two problems. Patterns that the agent learned disappear between conversations, and the window fills during extended interactions. The notebook pairs each problem with one capability.

Forgetting between conversations is answered by Claude's memory tool, whose tool type identifier is `memory_20250818`. It enables cross-conversation learning: Claude Sonnet 4.6 writes down what it learns so that it can look it up in the future, much as a person takes notes in a notebook and refers back to them.

The filling window is answered by context editing, which manages context automatically so that a long session stays manageable. Context editing has two strategies, tool use clearing and thinking management, and the developer can configure their triggers and retention policies.